A combinatorics enthusiast notices that reasoning alone keeps pointing her toward tidy symmetric constructions, yet none of them gives the best bound in an extremal problem.

The math-olympiad skill in the anthropics/claude-plugins-official repository cites this difficulty as the reason its deep-mode step cannot be skipped. Deep mode is an untimed agent, launched after an abstention at the verify stage, that may run small local computations. The skill says problems with √n or log n answers are often invisible to pure reasoning because the optimal structure is the asymmetric one.

Small cases can expose it. The deep agent's instruction includes this sentence: "If n≤10 brute force reveals a pattern the tight-budget solvers missed, that pattern IS the proof structure." The tight-budget solvers are the earlier, timed agents that use thinking only, so the deep agent may find a construction they could not see.